A prompt-injected web page can lead Claude to invoke a tool like `delete_file` with an unintended path, Anthropic's guidance for local MCP servers warns. The user's trust in the AI therefore says nothing about whether a given argument is safe, and a server should handle every tool input as untrusted. The warning appears near the top of `local-security.md`, the security reference shipped with the `build-mcpb` skill, which packages local stdio servers as MCPB bundles and is part of the `mcp-server-dev` plugin.